**Where does the StockPilot workshop keep its transcripts, tools and skills? I want to read them myself.**

All of these paths are inside the agent-decomposition folder of anthropics/cwc-workshops. Transcripts are written to `evals/reports/<timestamp>/<agent>.json`, and baseline numbers for the slow tasks are in `evals/baseline_starter.json`. The 12 legacy tools exist in two places: `agents/sandbox_tools.py`, which is uploaded as `tools.py`, and `agents/before/tools.py`, which is the copy used by the locally running before-agent. The 5 skills are at `.claude/skills/*/SKILL.md`. Helpers for Claude Managed Agents (CMA) are in `agents/cma.py`. For the decision framework itself, see "The decision framework" in `README.md`.